An earlier job description or template may already exist for a role, and three places are named for Claude to ask about: the user's Desktop, Google Drive and M365. Claude raises this question while collecting details about the position, ahead of any research or drafting. It is one of the role intake fields of job-post-builder, a skill in Anthropic's Small Business plugin.